To compare results, a developer at a subtitle-timing service runs the same file-processing agent on several models. She starts a lookup map from model name to "stable or preview" and to the special header each one might need for its hosted container.

The map is unnecessary. Those containers are cloud sandboxes in Claude Managed Agents, where each session gets its own fresh Linux container, and cloud sandboxes are in beta on every model. Choosing `claude-opus-5-6`, `claude-sonnet-5-5` or `claude-haiku-5-5` leaves the status the same.

The header does not vary either. A beta header gives access to a feature before it becomes part of the standard API, and cloud sandboxes require this one:

```
managed-agents-2026-04-01
```

She can replace the map with one constant holding that value and treat the feature as beta for whichever supported model a run uses.